A cartography studio wants a copy of every in-house Claude Enterprise add-on, with each version's files, saved to its own repository. The developer holds only a Compliance Access Key and assumes that she must ask for a different credential.

Plugins and plugin marketplaces belong to the Admin API's Plugins API and aren't part of the Compliance API, yet her key can work. While the Compliance API is on, a Compliance Access Key with `read:compliance_org_data` can call the Plugins API's read endpoints directly. It can:

- list plugins and retrieve a plugin
- list a plugin's versions, retrieve a version and download a version's files
- list a plugin's installation settings and its shares
- list plugin marketplaces and retrieve a marketplace

Each call reads one organization. When she paces the download loop, the Admin API's rate limits are the ones that apply; these calls don't count against the Compliance API's.